**`claude --version` when `API_TIMEOUT_MS` is `0`**

`claude --version` reports which Claude Code version is installed, and it is the check to run when every request fails with `Request timed out` while the `API_TIMEOUT_MS` environment variable is set to `0`.

```bash
claude --version
```

If the version is earlier than v2.1.305, there are two fixes: update Claude Code, or replace `0` with a positive value in milliseconds.